**The wedding planner's two error reports**

Two failures reach the developer of a wedding-planning assistant on the same morning. A couple's months-long chat returns a 400 error when the app asks for a summary, although the slow venue-availability check ended weeks ago. Several requests in the nightly bulk run also end in errors.

Both trace back to async tools on the Claude Messages API. The summary request sets the `compaction` parameter (compaction on demand). That returns a 400 error once `messages` holds a running result, which reports a call still in progress, or a late result, which arrives in a later message. The error persists even after every call has ended.

Batch processing is not available either. In a batch, a request with the wait tool or `status` ends with an `errored` result. The developer shortens chats with the `compact_20260112` edit and sends async requests outside batches.